A team lead at a logistics company, Marcus, wants to know what sequence his developers will go through before he recommends a guided workflow for new features. The `/feature-dev` command in the Feature Development Plugin (repository anthropics/claude-plugins-official) runs seven phases in a fixed order:

1. Discovery
2. Codebase Exploration
3. Clarifying Questions
4. Architecture Design
5. Implementation
6. Quality Review
7. Summary

The order follows the approach the command states for Claude: understand the codebase deeply, identify and ask about all underspecified details, design elegant architectures, and then implement. Marcus can see that building the feature comes fifth, after exploration, questions and design, and that a quality review and a closing summary follow it.